**Fewer than 10k cells: a smaller, more regularized model**

When a single-cell RNA-seq dataset holds under 10k cells, the scvi-tools skill in Anthropic's bio-research plugin suggests shrinking and regularizing the integration model. It uses 10 latent dimensions, a single layer and a dropout rate of 0.2, and it trains for up to 400 epochs in batches of 64. These values go to `scvi.model.SCVI`, the unsupervised scVI batch-correction model, and to its `train` method.

```python
model = scvi.model.SCVI(adata, n_latent=10, n_layers=1, dropout_rate=0.2)
model.train(max_epochs=400, batch_size=64)
```